Dmitri set `CLAUDE_GATEWAY_PROXY_IS_EGRESS_BOUNDARY=1` on his bank's Claude apps gateway, yet the proxy still receives requests for numeric addresses. It turns out his container platform adds a `NO_PROXY` value to every pod.

That variable requests proxy-only egress (v2.1.277 or later), where the gateway passes hostnames to the forward proxy without resolving them. The mode stays off unless all three of these hold in the gateway's environment:

1. `HTTPS_PROXY` or `HTTP_PROXY` is set.
2. `NO_PROXY` and `no_proxy` are empty.
3. `CLAUDE_GATEWAY_ALLOW_LOOPBACK` isn't turned on.

Dmitri fails the second condition. When a platform injects either variable into pods, the remedy is to set both `NO_PROXY` and `no_proxy` to an empty value on the gateway container. The mode is appropriate only if his proxy's allowlist is at least as strict as the gateway's own check.